**Q: I get what each of Anthropic's May 2025 API features does alone, but how would one agent use all four? Is there a concrete picture?**

Anthropic's May 22, 2025 announcement offered an illustrative example: a project management AI agent built on the Anthropic API. Such an agent could use the MCP connector, which links Claude to remote Model Context Protocol servers, with Asana to reference tasks and assign work. It could upload relevant reports via the Files API and analyze progress and risks with the code execution tool. Throughout, it could maintain full context while keeping costs down through extended prompt caching, the option to cache prompts for up to one hour. Anthropic gave this as an example of what an agent can do with the four beta features.